**Q: I just found the law-student plugin in Anthropic's claude-for-legal GitHub repository. What is the "cold-start-interview" thing it wants me to run first?**

A: It is the plugin's setup skill, and it does two jobs: an interview about you and an intake of your study materials. The interview covers your classes, your bar jurisdiction and your learning style. The skill frames learning style as a choice between "drill-me" and "explain-to-me", meaning whether you want to be pushed with questions or scaffolded. For the materials intake, it asks for past outlines, graded essays, old exams, MBE sets, syllabi and papers. What you share goes into a practice profile, a plain-text file that the plugin's other commands read.